**Q: I've been treating Claude Code's Accept edits mode as "file edits only, every command still gets a prompt." Correct?**

Not quite, and the gap matters. In the Accept edits permission mode, Claude edits files without asking, as you expected. Common filesystem commands such as `mkdir`, `mv` and `rm` also run without asking, so Claude can create directories, move files and remove files with no prompt. Other commands still require your approval. If you want to be asked before every file edit and every shell command, including those filesystem commands, Manual mode is the one that fits, because it has Claude request explicit permission for both.